**Remote Control auto-start and repo-local settings**

Remote Control auto-start in Claude Code was changed in version 2.1.222, released August 4, 2026. After that change, repo-local settings, meaning `.claude/settings.json` or `.claude/settings.local.json`, could no longer turn auto-start on. Those two files can still turn it off. To enable auto-start, set it at user scope through `/config`.